A business owner who turns down the CRM write still has a finished result. The XLSX spreadsheet of prospects then serves as the deliverable, and it counts as a complete outcome rather than a partial one. This position is set out in the output template for lead-finder, the prospect-list skill in Anthropic's Small Business plugin, which allows a CRM write only with the owner's approval.